**Viewing or changing a user profile's Google data controls (TypeScript, beta)**

One path, /v1/user_profiles/{user_profile_id}/providers/google/data_controls, serves both reading and modifying the Google data controls of a user profile. The HTTP verb decides which happens: GET reads and POST modifies, and either way the result is typed `BetaGoogleManagedDataControls`. In the Anthropic TypeScript SDK the POST is `update` and the GET is `retrieve`, both found under the beta namespace `client.beta.userProfiles.providers.google.dataControls`.

```ts
// change -> BetaGoogleManagedDataControls
client.beta.userProfiles.providers.google.dataControls.update(userProfileID, { ...params })
// read -> BetaGoogleManagedDataControls
client.beta.userProfiles.providers.google.dataControls.retrieve(userProfileID, { ...params })
```